Hard-coding `claude-mythos-5-2` seemed harmless while a genealogy startup tested its record-lookup agent, which searches parish archive websites. Then a partner asked to host a copy in its own cloud account.

The answer depends on which cloud. Among the models for the beta browser and computer use SDK toolsets (Python and TypeScript, Messages API), Claude Mythos 5.2 has the narrowest platform coverage. Only four platforms list it: the Claude API, Claude Models on Google Cloud (Anthropic managed), Claude Models on Google Cloud (Google managed) and Microsoft Foundry (hosted on Anthropic).

Amazon Bedrock, Claude Platform on AWS and Microsoft Foundry (hosted on Azure) do not list it. A partner on one of those three needs another model, so the startup should make the model name configurable. Claude Opus 5.5 is a workable fallback, because every supporting platform lists it.